The Model Context Protocol (MCP) becomes the critical layer, and the one that compounds, as production agents move to the cloud, Anthropic argued on April 22, 2026. A remote MCP server reaches every compatible client in any deployment environment, and the protocol handles auth, interactivity and rich semantics. As more clients adopt the spec and more extensions land in it, the same server gets more capable without its builder shipping anything new.